**An optional developer page before Claude's approval page**

A developer's own page, such as a "Continue with Claude" page, is an optional step in the beta sign-in with Claude flow for MCP connectors. The connector's authorization server can display it after receiving Claude's authorization request and before sending the person to Claude's approval page, which shows the OAuth app's name and requested details. Its purpose is to let people see the developer's site first. The flow does not require it.